**Checking whether a Managed Agents agent may spawn session threads**

To find out if an agent in the Claude Managed Agents beta Sessions API is allowed to spawn session threads, read the `type` value of its subagents setting. A value of `"enabled"` means spawning is permitted, and the object is a `BetaManagedAgentsSessionMultiagentSubagentsEnabled`. A value of `"disabled"` means spawning is not possible, and the object is a `BetaManagedAgentsMultiagentSubagentsDisabled`:

```json
{"type": "disabled"}
```

The union covering both variants is named `BetaManagedAgentsSessionMultiagentSubagents`.